**I'm new to Zoom development and keep running into the word "scopes." What do they control, and does anyone at Zoom look at them?**

Scopes define which API methods your Zoom General App can call. A General App is the modular app type on Zoom Marketplace, and its scopes have two properties described in the App Types reference of the partner-built Zoom plugin for Claude. First, they are restricted to specific resources. Second, someone does look at them: Zoom reviews an app's scopes during app submission. The scopes on your app are therefore both the boundary of the API methods it may call and part of what Zoom examines when you submit.